The system card for Claude Haiku 5.5 is an Anthropic document with two subjects: the safety evaluations of the model and the decisions made about deploying it. It is hosted at https://www.anthropic.com/document/claude-haiku-5-5-system-card. The card concerns the model released on October 7, 2026, whose Claude API ID is `claude-haiku-5-5`, and it should not be confused with the published system prompt, despite the similar name.